`client.beta` in the Anthropic SDK holds the namespaces for Claude Managed Agents (beta), and the namespace of a call decides which beta header the SDK attaches.

| Namespace under `client.beta` | Header set by the SDK |
|---|---|
| `agents`, `environments`, `sessions`, `vaults`, `deployments`, `deployment_runs` | `managed-agents-2026-04-01` |
| `memory_stores` | `agent-memory-2026-07-22` |

`client.beta.files` appears in neither row. It does not add `managed-agents-2026-04-01`, which a listing filtered by `scope_id` needs passed explicitly.